# The `tool_result` block for a completed call in the Rust MCP client

For a tool call that completes, the Rust client in the Model Context Protocol (MCP) "Build an MCP client" tutorial, docs version 2026-07-28, builds a `tool_result` block with four fields. `tool_use_id` is the `id` of Claude's `tool_use` request, `content` is the payload taken from the MCP result, and `is_error` copies the MCP result's own flag, defaulting to false when the flag is absent.

```rust
tool_results.push(json!({
    "type": "tool_result",
    "tool_use_id": id,
    "content": payload,
    "is_error": tool_result.is_error.unwrap_or(false),
}));
```